**Q: How do I deploy the GL Reconciler from Claude for Financial Services as a Managed Agent? I'm assuming its subagent delegation is out of preview.**

That assumption is mistaken: the `anthropics/financial-services` README marks subagent delegation (`callable_agents`) as a Research Preview capability, and it points to the per-agent READMEs for security and handoff guidance. To deploy as a Claude Managed Agent, export your API key and run the deploy script with the agent's name:

```bash
export ANTHROPIC_API_KEY=sk-ant-...
scripts/deploy-managed-agent.sh gl-reconciler
```

The script resolves file references, uploads skills, creates leaf-worker subagents and POSTs the orchestrator to `/v1/agents`.